The Case Analysis Memo template belongs to the memo skill of the legal-clinic plugin in Anthropic's claude-for-legal repository, and its parts follow a set order. First comes the Bottom line: take the case, decline because of X, or need more info on Y with a stated next step. Issues Presented follows, with each issue phrased as a question. Each issue then gets a block with Rule, Application and Conclusion. After those blocks come Strengths, Weaknesses, Open Questions and a Research gaps summary.